Three days after a craft brewery's recipe-scaling agent finished a batch sheet, the head brewer wants to adjust the hop schedule. The developer has been searching the Python SDK for a "reopen" or "continue" method and can't find one.

Claude Managed Agents (in beta) doesn't need such a method. A session, the stateful conversation between your app and the agent, persists between interactions. To pick the work back up, send an ordinary `user.message` event to the session ID you stored earlier:

```python
client.beta.sessions.events.send(
    stored_session_id,
    events=[
        {
            "type": "user.message",
            "content": [
                {"type": "text", "text": "Move the second hop addition to 15 minutes."},
            ],
        },
    ],
)
```

This is the same event type that starts work in a new session. One exception applies: no event resumes a session paused at its budget. That work continues when you raise the budget above the consumed list cost or remove it.